# Briefing: academic integrity and the claude-for-legal Law Student Plugin

**The instruction.** The README for the Law Student Plugin in Anthropic's claude-for-legal repository tells students to consult two documents before using the plugin on graded work: the school's honor code and the professor's syllabus policy on AI tools. It lists take-home exams, graded writing assignments, journal notes and papers as examples of such work.

**The reason.** Many schools prohibit or restrict AI on graded work, the README says, and the rules differ from course to course and from professor to professor. Using the plugin where a school prohibits it is an honor code violation, and in the README's words "the consequences are yours, not the tool's." A student who is unsure should ask the professor in writing.

**How the design relates.** The plugin is built for study and practice. The README calls every output a study scaffold and not a model answer. The plugin organizes a student's thinking, drills by Socratic questioning and flags what the student got wrong. It declines to produce the outline, brief or essay, since doing so would defeat the purpose. Citations in study materials are tagged so that they get verified.

**Skills that withhold on purpose.**
- `/law-student:socratic-drill [subject]` asks, hears the student's reply and pushes back. The answer is never handed over.
- `/law-student:cold-call-prep [case]` predicts the questions a professor may put to a student called on in class and runs drills on them.
- `/law-student:irac-practice` assesses an IRAC essay (issue, rule, application, conclusion) for structure, issues, rules and analysis. It follows patterns across sessions and never rewrites the essay.

**The warning.** The README closes its guidance on this topic with "Don't work around the guardrails."